A code-review assistant built on Claude Opus 5.6 posts its findings to a team chat by calling a messaging tool. Each finding is a bullet, often ending with a snippet. In the rendered message the snippets sit flush left, detached from their bullets, and one list turns into several.

When a bullet finishes with a quote or a code block, Claude Opus 5.6 can leave that block without indentation, and the list splits at that point. Anthropic's testing saw this most often when the model was writing messages through a tool, as this assistant does. One sentence in the system prompt addresses it:

```text
When a quote or code block belongs to a bullet, indent it under that bullet so the list stays one list.
```

Lists stopped splitting in Anthropic's testing once the sentence was present. Add it if you observe the symptom, and introduce the change in new conversations.